"Eligible", with nothing further attached, is the HIPAA data handling status for requests sent to Claude at `/v1/messages`. No extra detail is listed to describe or qualify it, and it indicates eligibility for HIPAA readiness. The feature that holds this status is the Messages API, the direct model prompting option among Anthropic's two ways of building with Claude.